**Some calls run and one is denied after a billing problem**

Consider a Claude Managed Agents (beta) session with async tools whose primary thread has stopped. Scripts are still calling tools, your follow-up message hasn't ended them, and yet a call under the `auto` permission policy was denied. These observations are consistent with one another. The `auto` policy is able to deny a call on account of a `billing_error`, even though that stop otherwise lets new calls run and lets scripts stay open through your next message.